Suppose a Model Context Protocol (MCP) feature has a Final deprecation SEP and a contributor wants to give implementers more time, or bring the feature back to Active. Either change alters what the project committed to, so each needs a new SEP. Cutting the twelve-month minimum because an active security risk has surfaced does too, through a short expedited-removal SEP that references the original. Ordinary on-schedule removal changes nothing and proceeds without one. SEP-2596, the Specification Feature Lifecycle and Deprecation Policy created 2026-04-17, draws this line.